Midway through a support conversation, an airline's help-desk app is supposed to cut off the agent's connection to the refund system once the ticket passes to a human. The developer's code updates the session and drops the connected server from it. On self-hosted Claude Managed Agents 0.20.0 that update comes back with a `400` error, and the agent can still reach the refund tools.

The refund system is attached as an MCP server, and the session also holds a toolset for that server. In 0.20.0, removing an MCP server from a session takes two changes: the server and its toolset must both be removed, in the same update. An update that leaves out either change returns `400`, and the agent keeps its access.

The handoff code should therefore send one update containing both removals, and treat a `400` response as a sign that access is still in place.